Cursor consistency is a SHOULD-level rule for servers in the MCP Events extension (SEP-3415, Final, created 2026-10-05). A cursor is the opaque string that marks a position in an event stream. Once an event type has returned a non-null cursor, it SHOULD return one every time, and an event type that returns `null` SHOULD keep returning `null`. Clients can then branch a single time, when they subscribe, instead of on each delivery.